**Two parts compared: "Launch a pilot" and "Real results"**

The Enterprise AI Transformation Guide for Life Sciences, which Anthropic offers on claude.com, has four parts: "Lay the foundation," "Launch a pilot," "Scale impact" and "Real results." The second and fourth both deal with measurement, one before a project begins and the other after the work has been done.

| | "Launch a pilot" | "Real results" |
|---|---|---|
| Position in the guide | Second part | Fourth part |
| Main content | Use cases that work best for pilot programs | Before-and-after numbers from four organizations |
| Subjects named | Scientific documentation, literature synthesis, protocol analysis | The customer's challenge, what it built on Claude, the measured outcome |
| Treatment of measurement | Setting success metrics before going live | Outcomes across documentation time, analysis speed and submission quality |

"Launch a pilot" is instructional. Beyond choosing projects and fixing metrics in advance, it covers how to design pilots that create cross-functional momentum. "Real results" is a record of customer experience, and each of its examples covers the same three elements.

Both parts sit against the background that Anthropic describes on its Life sciences AI adoption index page. There Anthropic says that AI errors in life sciences have real consequences, citing a flawed protocol, a citation that doesn't hold up under review, and a misplaced finding in a regulatory submission. It adds that the field's data is fragmented across discovery, development and manufacturing.